Message threads, context editing and compaction on the Claude API are aimed at the same long conversations. A thread cuts what later calls upload, context editing clears older content on the server, and compaction summarizes it. Where a thread excludes one of these that the workload needs, treat the two as alternatives and measure each. If a substitute takes the excluded technique's place, it alters what the model reads, so recall must be checked on the eval again.